A newsroom headline assistant relies on a long house-style prompt, several tools, an MCP server connection, and a schema for its output. A newspaper wants conversation records stored in its own bucket, and the developer starts sketching a job to scrub those details out beforehand.

For those four items, the job isn't needed on Claude Platform. When a customer holds their own bucket under Enterprise Frontier Safeguards (EFS), the Transcripts written there leave out the platform company's:

- system prompt
- tool definitions
- MCP server definitions
- output schemas

The omission is stated for Claude Platform, so the developer shouldn't assume it for other platforms. She should tell the newspaper ahead of time so that the missing parts don't look like an error. Before connecting the bucket, she should also read what the customer can see.